**Can I mark `actor.ip_address` as required in my schema?**

*Every activity has an actor, so surely every activity has an IP, user agent, and user ID. I'm defining strict types for the Claude Compliance API Activity Feed.*

That schema would reject valid activities. The actor's fields depend on `actor.type`, the discriminator that says what kind of actor performed the action. `actor.user_id` and `actor.email_address` are present when the type is `user_actor`. `actor.ip_address` and `actor.user_agent` are absent on some types, for example `anthropic_actor` and `scim_directory_sync_actor`.

Model the actor as a set of variants keyed on `actor.type`, or make these four fields optional. Either way, check the type before reading any of them.